Six tools are listed for the integration that brings an organization's Coursera catalog into Claude conversations. Half of them have search in their names: `search_courses`, `search_videos` and `search_hands_on_learning`. The remaining three are `get_course_material`, `coursera_roleplay_practice` and `coursera_learning_canvas`. Together they form the tool list of the Coursera connector, as shown on its page in the Claude marketplace on claude.com.